After every redeploy, a recipe app's checker forgets what it saw before, because the last signed summary of Anthropic's access record lives only in process memory. Each fresh start can say the record is consistent today and nothing more. With the Access Transparency transparency log, a beta feature read through the Compliance API, the history guarantee depends on a checkpoint you keep. A checkpoint is the signed statement of the log's size and root hash, and Anthropic publishes a new one whenever the log grows.

Write the last verified checkpoint to durable storage. On the next run, check a consistency proof from that saved checkpoint to the latest, which shows the log has stayed consistent since you started watching. Schedule the run at least daily; hourly is a reasonable cadence.